**Q: New to this. Am I right that with Canva in Claude I can go from a rough outline to a branded slide deck?**

Yes, that matches how Anthropic described it. The Canva interactive connector, announced on January 26, 2026, lets you create presentation outlines and then customize branding and design in real time to produce client-ready decks. The outline comes first, and the branding and design changes follow. "Interactive connector" is Anthropic's term for a tool that opens right inside a Claude conversation. The technology behind it is MCP Apps, an extension to the Model Context Protocol, the open standard for connecting tools to AI applications.